**My script assumes every `anthropic_beta_external_storage` ID begins with `estrg_`. Safe assumption?**

Not in every case. The read-only `id` of this Anthropic Terraform provider resource is normally the External Storage ID, and that does start with `estrg_`. The exception is access through Claude Platform on AWS: there, storage whose `provider_config.type` is `aws` uses its bucket ARN as the ID instead, in the form `arn:<partition>:s3:::<bucket_name>`. The `<partition>` part is the partition of the region the bucket is in. If your script might see storage set up that way, it needs to accept both forms.